**Q: My `autoMode.allow` list has no `"$defaults"` entry. Does that wipe out the built-in rule about scheduled-task prompts?**

Not since Claude Code 2.1.316. That version, released October 31, 2026, changed auto mode so that an `autoMode.allow` list without `"$defaults"` no longer removes the built-in rule on scheduled-task prompts. Before the change, leaving `"$defaults"` out of the list removed that rule; after it, the rule stays in place whether or not the entry is there. The change named only the rule on scheduled-task prompts, so don't read it as covering other built-in rules. Run `claude --version` to see which behavior your installation has.